**Q: I keep typing the same string of git commands all day in Claude Code. Does Anthropic have a plugin that shortens that?**

Yes, the Commit Commands Plugin. It is a Claude Code plugin kept in Anthropic's `claude-plugins-official` GitHub repository, in the folder `plugins/commit-commands`, and it automates common git operations. Its stated aim is to reduce context switching and manual command execution, so a single slash command (a command typed with a leading `/`) stands in for several git commands. It provides three of them:

```bash
/commit
/commit-push-pr
/clean_gone
```

The first creates a commit with a generated message. The second commits, pushes and opens a pull request in one step. The third removes local branches that have already been deleted from the remote repository.